**Q: How do I get Claude API list results one page at a time in TypeScript, so that I control when the next page loads?**

Await the list call directly. In the Anthropic TypeScript SDK, that returns a single page, and its items are in `page.data`. Two convenience methods move you forward: `hasNextPage()` tells you whether another page exists, and `getNextPage()` fetches it.

Here is the pattern with message batches:

```typescript
let page = await client.messages.batches.list({ limit: 20 });
for (const messageBatch of page.data) {
  console.log(messageBatch);
}

while (page.hasNextPage()) {
  page = await page.getNextPage();
  for (const messageBatch of page.data) {
    console.log(messageBatch);
  }
}
```

Declare `page` with `let`, because the loop reassigns it. The alternative to manual paging is `for await ... of` on the list call, which fetches more pages automatically.